Attributing a streamed answer to the model named at the opening of the stream gives a wrong result if a refusal caused a switch midway. With the Claude API's server-side fallback beta, `message_start` reports the originally requested model before any such switch occurs. A client that records the answering model should find the final `fallback` block and take the value of `to.model`.